**Is there anything on Claude Academy aimed at students specifically? And how long would it take me?**

Yes. The Claude Academy course AI Fluency for students is built for that audience. It helps students develop AI fluency skills for three purposes, which are learning, career planning, and academic success, and it does so through responsible collaboration with AI. The course is listed at 3 hours and includes 1 quiz. One of its stated outcomes is that you can explain what AI Fluency means and why it matters for your academic and professional future.